Reading `ca.crt` directly with `openssl x509 -in ca.crt`, from the directory where the file sits, yields the SHA-256 fingerprint of a certificate authority (CA):

```bash
openssl x509 -in ca.crt -noout -fingerprint -sha256 | cut -d= -f2 | tr -d : | tr A-F a-f
```

For an MCP tunnel in Claude Enterprise on release 3.0.0 or later, this is the form to choose over the Helm-specific or Docker Compose-specific fingerprint command whenever the install uses your own server certificate, however it is deployed. Pick the file for the CA that signed the deployed `tls.crt`.